`only when the call's tool is a custom tool that the request defines` also shows up when a custom tool's definition has been removed from a Claude Messages API request although one of its calls has a running result in `messages`. For this 400 error, restore the definition and include it in every later request, even once the call has ended. Deleting only a late result from the conversation changes nothing, since the running result requires the definition as well.